**Two scores decide whether an edit survives**

Every edit made while hill-climbing a Claude-powered app on an eval produces a train score, from the cases studied during tuning, and a test score, from the cases that were not studied. An edit that lifts train alone has overfit and gets undone. One that drags train down as well gets undone before anything else is tried. The odd result, a lower train score next to a higher test score, earns a repeat run, and the edit stays only when the repeat agrees. These three outcomes form the keep-or-revert rule of the `/claude-api hillclimb` loop.